A logistics company's administrator hears that dispatchers can reach their office computers' files from their phones and can set work to run on a schedule. He only remembers giving them chat.

On the Claude Enterprise plan, these are the capabilities Computer access and Routines (now labeled Scheduled tasks). If either is on for the organization, custom roles that include Chat, Claude Code, Cowork, Chat and Cowork unified, or Claude in Chrome have that capability turned on, so users' access doesn't change. Roles set to "All capabilities" or "All generally available" include both automatically.

To restrict either one, he edits the dispatchers' role in Organization settings > Roles and turns it off under Remote sessions on the Capabilities tab. Turning off Scheduled tasks also turns off scheduled tasks for Cowork in the cloud and scheduled routines in the new unified Claude experience.